Faced with a long list of chart options, Rafael, the only infrastructure person at a small startup, wants the shortest file that gets Claude agent sessions running on his cluster.

The `cma-sandboxes` Helm chart for Claude Managed Agents (CMA) self-hosted sandboxes needs three settings from him. This `cma-values.yaml` suits a GKE cluster against `api.anthropic.com`:

```yaml
platform: gke
egress:
  clusterCIDRs:
    - 203.0.113.10/32        # the cluster's API endpoint
  cmaServer:
    public: true
```

`platform` is the kind of cluster: `gke` for GKE with the Agent Sandbox add-on, `eks`, or `generic` for any other cluster with the upstream Agent Sandbox controller. `egress.cmaServer` says where the CMA server is. The third is either `egress.clusterCIDRs` or `egress.clusterIsPrivate: true`. The CIDR list names the cluster's API endpoint and any range of his outside the private ranges, so that sandboxes are kept off them. Helm refuses an empty list unless `egress.clusterIsPrivate` is `true`.